**Fixing a dashboard that polls sandbox options or egress data**

An internal dashboard that reads `/cma-server/environments/{id}/sandbox_options` or `/cma-server/sessions/{id}/egress` starts getting `400` errors on self-hosted Claude Managed Agents 0.20.0 unless it sends an additional beta. The same happens with `sessions/{id}/sandbox` and `admin/model_requests/{message_id}` under `/cma-server/`. Change those individual calls, not the client-wide defaults, and wait until the upgrade is finished if you're coming from 0.17.0 or earlier. The value to add to `anthropic-beta` is `self-hosted-2026-12-01`.